A wedding-planning service uses Claude in two places. Couples brainstorm vows in a chat window and want the words to appear as they are written. Separately, a background job drafts full vendor schedules that get emailed later. The developer wonders whether these need two different integrations.

Messages API streaming through an Anthropic SDK covers both, and the deciding question is whether the text is needed before the response ends. For the chat window, the Python code opens `client.messages.stream(...)` and loops over `stream.text_stream`, handling each piece of text on arrival. For the schedules, it opens the same stream and calls `stream.get_final_message()`. The SDK then streams internally and returns one complete `Message` object, identical to what `client.messages.create()` returns, so the job never has to handle individual events.